**Drafting weekly check-ins to outside firms**

In-house litigators whose cases are mostly handled by outside firms need regular updates from those firms. Anthropic's claude-for-legal repository on GitHub addresses this with a skill that prepares the weekly request emails for the whole active portfolio. Every matter in scope receives its own draft as a markdown file, and matching drafts appear in Gmail only if the Gmail MCP server is available in the user's environment. The skill is called oc-status, and it ships in the litigation-legal plugin.